**`SESSION_STORE_POSTGRES_URL`**

`SESSION_STORE_POSTGRES_URL` is the environment variable that enables the tests for `PostgresSessionStore`, the Postgres reference session store adapter in the Claude Agent SDK for Python. When the variable is not set, those tests skip automatically. They run live-only against a real Postgres server, because Postgres has no in-process mock comparable to `moto`, which mocks S3, or `fakeredis`, which mocks Redis, for the other two reference adapters.